# Before and after: lifting confirmation from a trusted MCP server

One added key changes how an MCP toolset behaves in Claude Managed Agents (beta). Both listings use the Python SDK on the Claude API.

**Before.** The entry names its server and sets no permission policy, the setting that controls which tool calls run:

```python
{"type": "mcp_toolset", "mcp_server_name": "github"}
```

MCP toolsets default to `always_ask` in the API, so each GitHub call waits for approval. The agent toolset and custom tools default the other way, to `always_allow`. On Amazon Bedrock, an agent toolset or MCP toolset without a policy gets `auto`, or `always_ask` where `auto` isn't available.

**After.** With a `default_config`, the GitHub tools run without confirmation:

```python
agent = client.beta.agents.create(
    name="Dev Assistant",
    model="claude-opus-5-6",
    mcp_servers=[
        {"type": "url", "name": "github", "url": "https://mcp.example.com/github"},
    ],
    tools=[
        {"type": "agent_toolset_20260401"},
        {
            "type": "mcp_toolset",
            "mcp_server_name": "github",
            "default_config": {
                "permission_policy": {"type": "always_allow"},
            },
        },
    ],
)
```

**What stayed the same.** The string `"github"` still appears twice, because `mcp_server_name` has to match the `name` of a server in `mcp_servers`.

**What grew.** The policy covers the server's present tools and any tool that the server adds later. A new tool would therefore run unchecked as well, so reserve `always_allow` for an MCP server that you trust.

**What the change leaves alone.** If you apply it by updating an existing agent, sessions already running keep their original toolset configuration. Only later sessions pick it up, and an existing session changes when you update that session's tools.